Priya maintains a small web service, and she wants every teammate who opens the project's development container to find Anthropic's command-line coding tool already installed, so that nobody has to set it up by hand.

The claude-code devcontainer feature, kept in Anthropic's GitHub repository anthropics/devcontainer-features, does this job. It installs the Claude Code CLI globally in the dev container. Priya turns it on by listing it under `features` in her devcontainer.json, the file that configures the container:

```json
"features": {
    "ghcr.io/anthropics/devcontainer-features/claude-code:1": {}
}
```

There is one prerequisite to check before she commits the change. The claude-code feature requires both Node.js and npm to be available in the container, so Priya has to decide where they will come from, whether from her base image, from a separate Node.js feature, or from the claude-code feature's own best-effort installation.